The operations manager of a restaurant-booking app wants to update a control on the Security posture page in claude.ai, but the button she needs will not respond. A notice already sits on the attestation before she opens anything.

The notice reads "This attestation may have a comment that couldn't be loaded." It appears in two places: on the attestation itself and in the dialog box, where **Attest** cannot be clicked. The page blocks the save on purpose, because saving might delete a comment that is hidden from her.

She should reload the page first and try again. If the page simply failed to load the comments for her, a reload can end the message. She should not clear the attestation to get unstuck: clearing deletes any comment on it, the deletion cannot be undone, and the message might remain afterward.